An audit process can now include Cowork and Claude Code sessions that run on users' machines, Anthropic said on August 11, 2026, though it qualified the claim by noting some exceptions. Compliance teams do this with session transcripts, a capability in beta for Enterprise organizations. The source of those transcripts is the Compliance API.